**Checking a completed change against the running app**

Suppose Claude Code has finished adding a feature, and you want that change checked against the application as it actually runs. Claude Code has a command for this moment. The thing being examined is the finished change, and the thing it is checked against is the running app. To start that check, run `/verify` in Claude Code after the work is done.